**Q: I cloned our repo, and the eval my colleague made with `/claude-api build-eval` has no `report.html` and no script to generate it. Did they forget to commit something?**

Probably not. The report is derived output that is normally git-ignored, and the lite report builder, `build-report-lite.mjs`, ships with the claude-api skill instead of your repo.

To regenerate the report, run any `/claude-api` command. That extracts `shared/evals/report/build-report-lite.mjs` together with the skill's guides. Then run the builder with `node` on the flow directory:

```bash
R="<base directory>/shared/evals/report"
B="$R/build-report.mjs"; [ -f "$B" ] || B="$R/build-report-lite.mjs"
node "$B" .claude/hillclimb/<flow>/
```

Replace `<base directory>` with the "Base directory for this skill" shown when the skill loads. The snippet uses the full builder if it exists and otherwise falls back to the lite one.